Design systems built at claude.ai/design can be made usable in any Claude chat, Claude Code included, by turning each one into an artifact. Open the "Design" tab at the bottom of the Claude sidebar, then click the banner's "Migrate team design systems" option. The results may need some tidying afterward. For that, every migrated design system carries a banner of its own, and clicking "Let Claude clean it up" there has Claude straighten out the guide, tokens, and components. The design systems feature is a beta for Pro, Max, Team, and Enterprise plans.